Claude connector admin controls stayed the same with Anthropic's November 10, 2026 update to interactive connectors. Admins can restrict a connector's tools in the way they did before the update. In an organization that already allows all of a connector's tools, that connector's new interactive features appear as they roll out.